Whichever active model an application uses on the Claude API, its prompts can be measured in input tokens before they are sent. That holds across families: Fable (`claude-fable-5-2`), Mythos (`claude-mythos-5-2`, `claude-mythos-preview`), Opus (`claude-opus-5-6`, `claude-opus-4-8`, `claude-opus-4-5-20251101`), Sonnet (`claude-sonnet-5-6`, `claude-sonnet-4-6`) and Haiku (`claude-haiku-5-5`, `claude-haiku-4-5-20251001`), among other IDs. The feature is token counting, called through `messages/count_tokens`.